**Q: Help! My first run of the Agent Proxy egress script, outside the rule, is full of FAIL lines. I thought FAIL always meant something was broken?**

In the control run it doesn't. `egress-check.sh` tests the egress rule that restricts Claude Code runners using the self-hosted Agent Proxy (public beta), and it prints `FAIL` when a path that should be blocked is open. Outside the rule those paths are open, so lines ending in `connects` or `answers` print `FAIL`, as expected:

```
FAIL outside IPv4 connects
FAIL name lookup answers
```

Look instead at any control-run line ending in `is blocked`. Fix the address for that line, or ignore the line if your network lacks that path. Every line needs to start with `PASS` only in the second run, under the rule.